**Q: Once I attach to a background session in Claude Code, is it a cut-down mode, or can I use my normal slash commands?**

It's the full experience with a couple of gaps. While you're attached to a background session, which is a Claude Code conversation that keeps running without a terminal, your commands, keyboard shortcuts and other features work.

The exceptions to know about:

* A `/ship` or `/steward` watch won't start in a background session.
* On Linux, `/desktop` isn't available in a background session.

Being attached doesn't lift either limit, since the session is still a background one while you're looking at it. Agent view, the `claude agents` screen for these sessions, is in research preview and may change.